`/regulatory-legal:cold-start-interview`, from Anthropic's claude-for-legal repository, puts its escalation question in plain English: when a review finds something that needs a more senior sign-off, who does it go to? The examples given are a policy gap that needs a company decision, a comment letter that takes a position on behalf of the company, a material regulatory change that rewrites practice, and a decision above the user's authority. The user answers with a name, a role (the GC, the CCO, their boss), or "I decide myself." That answer tells the plugin when to say "you can handle this" versus "loop in [X]."